Circleback's custom automations act on what comes up in meetings. According to Anthropic's case study on the Claude-powered platform, they do four kinds of work: they identify feature requests, create tasks in Linear, update CRMs (customer relationship management systems), and route product feedback to the right teams.